**Prompts came back after a policy change**

*I edited our plugin server lists in the Enterprise Admin Console this morning, and now users of Claude Desktop on 3P say Claude is asking for approval again, even on a tool I have at `"allow"`. Did I break the policy?*

Probably not, since this can follow such a change. After you change a tool's policy or the plugin server lists (`allowedPluginMcpServers` and `deniedPluginMcpServers`) from the Enterprise Admin Console or a bootstrap server, users can see the approval prompt again until the app restarts. That holds even for a plugin MCP server tool set to `"allow"`. Have users restart Claude Desktop, then check whether the prompt still appears.